# Code Review: A Python Role Exporter for the Claude Compliance API

The function under review reads responses from List Compliance Roles (`GET /v1/compliance/organizations/{org_uuid}/roles`) in the Claude Compliance API. The `fetch` argument is the author's own helper, which sends the given query parameters and returns the parsed JSON.

```python
def export_roles(fetch):
    rows, page = [], 1
    while True:
        body = fetch({"page": page})
        for role in body["data"]:
            rows.append((role["id"], parse_time(role["created_at"])))
        if not body["data"]:
            return rows
        page += 1
```

**`page` is not a page number.** It takes the token that the previous response returned in `next_page`. The token is opaque: pass it back unchanged and never build, decode or interpret it, since the format can change without notice.

**The stopping test uses the wrong signal.** The response states in `has_more` whether further records remain, so the loop should end on that boolean.

**`parse_time` can receive `None`.** Both `created_at` and `updated_at` are RFC 3339 date-time strings, such as `2025-03-12T18:22:41.123456Z`, but either may be null.

**Keeping `id` as text is correct.** It is a tagged ID, a string role identifier like `rbac_role_01SGBg3kEnZrdsVR2QmyJbvD`.

The revised version:

```python
def export_roles(fetch):
    rows, params = [], {}
    while True:
        body = fetch(params)
        for role in body["data"]:
            created = role["created_at"]
            rows.append((role["id"], parse_time(created) if created else None))
        if not body["has_more"]:
            return rows
        params = {"page": body["next_page"]}
```

The first call now omits `page`, which is optional, and each later call carries the token from the response before it.